Restricting what end customers can submit, what gets shown to them, or both is the job of the product, and a system prompt can't take that job over. Prompt wording is a useful aid and no more than an aid. When an offering built on Claude Platform has such restrictions enforced by its own product, it has the kind of limits required to count as non-promptable.